Two separate things can leave reasoning text missing from a Claude API stream. The first is the default: with Opus 4.7+, Sonnet 5+, Mythos 5/5.1/5.2 or Fable 5/5.1/5.2, thinking display is omitted unless the request opts in, so `thinking: { type: "adaptive" }` alone returns empty thinking text. The second is timing, since on Claude Sonnet 5.6 and Claude Opus 5.6 a summary does not arrive until its thinking block is finished. The opt-in that resolves the first case is `display: "summarized"`, written inside the `thinking` object.